Exposure, reserves and insurance tender are where risk triage goes for a matter that is being defended, while case value and contingency economics are where it goes for a matter on the plaintiff side. Anthropic's litigation-legal plugin, in the claude-for-legal GitHub repository, chooses between these two routes by posture. The value that drives the routing in downstream skills is the "Our role" field captured during identification by the `/matter-intake` skill.